Writing to the database first and replying second seemed sensible when a news-summary app's developer built her trace receiver. Under load the writes take seven seconds, and the Claude Console now reports a timeout.

The Claude API sets time limits when it delivers OpenTelemetry spans to a destination, the OTLP endpoint registered to receive them. For each request, the endpoint must complete the TLS handshake within 5 seconds and send the response headers within 5 seconds. The delivery as a whole times out after 10 seconds, and that total includes any resend, such as the uncompressed one that follows a rejected gzip request.

A seven-second write misses the 5-second limit on response headers. She changes the receiver to accept the data, respond, and store it afterward. The API retries timed-out deliveries later, but only a limited number of times.